Claude Tag, Anthropic's hosted Slack app, runs the same engine as Claude Code but handles credentials differently. Claude Code acts with the credentials of the person running it. A Claude Tag session has no single answer to that question: what it acts with depends on where `@Claude` was tagged. In a Slack channel it uses service accounts that an admin provisioned, and in a one-to-one direct message it runs on the user's own claude.ai account.